**`SDKUserMessage` in the TypeScript Agent SDK**

`SDKUserMessage` is the user input message type in `@anthropic-ai/claude-agent-sdk`. Three of its fields are required: `type`, which is always `"user"`; `message`, a `MessageParam` from the Anthropic SDK; and `parent_tool_use_id`, which is a string or `null`. Every other field in the definition below carries a `?` and can be left out.

```typescript
type SDKUserMessage = {
  type: "user";
  uuid?: UUID;
  session_id?: string;
  agent_id?: string;
  message: MessageParam; // From Anthropic SDK
  pasted_content?: MessageParam["content"][];
  parent_tool_use_id: string | null;
  isSynthetic?: boolean;
  shouldQuery?: boolean;
  client_composed?: true;
  tool_use_result?: unknown;
  priority?: "now" | "next" | "later";
  origin?: SDKMessageOrigin;
  inline_pastes?: string[];
};
```